Before upgrading the model behind a car-dealership chat widget, a developer notices that the new model is one that requires data retention, while the widget's workspace is on Legacy ZDR (Zero Data Retention). Will the calls go through?

They will only if Anthropic has authorized the organization to use that model under Legacy ZDR. Without the authorization, requests to the model fail.

An unauthorized organization has two other places to send the traffic:

- **A workspace that uses Enterprise Frontier Safeguards (EFS).** EFS is in beta and is ZDR for eligible organizations. Anthropic doesn't retain prompts and responses, and Sealed Safety Data is written to storage the customer owns.
- **A workspace on Anthropic-managed storage.** Here Anthropic stores encrypted copies of the prompts and responses.

The developer should confirm the authorization, or pick one of these workspaces, before shipping the model change.